Which permission wins when one person holds two? The release manager at a pet-grooming appointment app is asking because her groups in claude.ai carry two custom roles. One gives read-only access to the organization's security review page, and the other lets her record attestations.

On the Security posture page in claude.ai, the first matching tier applies, in this order:

1. **Owner**, **Primary owner**, or a custom role with **Owner access**
2. **Can manage**
3. **Can view**

She fits both **Can manage** and **Can view**, so **Can manage** applies. She can see the page, attest and clear attestations, but she cannot turn the page off and on. If one of her custom roles also had **Owner access**, the first tier would apply and she could. Custom roles count for this page only when her role type on the Members page is **Custom**.